**`remote.defaultEnvironmentId` in Claude Code**

`remote.defaultEnvironmentId` picks the default cloud environment for the `claude --cloud` command in Claude Code. The key can go in any settings file: user, project, local or managed. One exception applies to its value. A self-hosted `ccpool_` ID is read only from user settings (`~/.claude/settings.json`), from managed settings and from `--settings`, so project and local files cannot supply that kind of ID.